**We have one bucket and two Anthropic organizations. Can both use it for Enterprise Frontier Safeguards, and what else changes when we connect it?**

Plan to use the bucket with one Anthropic organization only. Customer-owned storage for Enterprise Frontier Safeguards (EFS, in beta on Claude Platform) brings other changes too. It can permanently turn on Access Transparency, which records Anthropic personnel access to the data it covers. It also needs Anthropic Human Review to be off, so people at your organization must review Safety Cases.

The step is only partly reversible. You can change the bucket, and you can stop using it, but stopping takes the workspace off EFS.